`messages` has a required position in the request body when prompt caching is combined with Resumable Messages, the beta feature for continuing a stopped turn with a token, on Claude Models on Google Cloud (Google managed). It goes ahead of `resumption` and ahead of any other top-level field whose value changes during the turn, such as `max_tokens`. Apply the order to every request body. Code that uses the Python, Go, Java, or PHP SDK follows another rule and holds `max_tokens` constant for the turn.

Key order when `max_tokens` changes during the turn:

```text
messages
resumption
max_tokens
```